**Confining the commands an agent runs**

A backend engineer named Tomás is building a dependency-upgrade agent that runs shell commands on his workstation. He wants those commands fenced in, with limits on the network, and he would rather declare that in code than maintain a wrapper script around every command.

The TypeScript Agent SDK (`@anthropic-ai/claude-agent-sdk`) covers this with `SandboxSettings`, the object passed as the `sandbox` option of `query()`. It enables command sandboxing and configures network restrictions programmatically. The `enabled` field defaults to `false`, so Tomás's commands aren't sandboxed until he sets `enabled: true`:

```typescript
import { query } from "@anthropic-ai/claude-agent-sdk";

for await (const message of query({
  prompt: "Upgrade the outdated dependencies",
  options: { sandbox: { enabled: true } }
})) {
  if ("result" in message) console.log(message.result);
}
```

The sandbox depends on platform support, and by default the session stops at startup if an enabled sandbox fails its startup check.